# Decision guide: Auto mode work in Claude Desktop after February 16, 2027

Claude Code's built-in safety check, which can stand in when the model provider behind an LLM gateway doesn't review Auto mode actions, ends for all organizations on February 16, 2027. Where a gateway or provider misses the requirements, sessions that ask for the review produce a card or notice, silence, `Blocked` actions, or failed turns. After the end date the built-in check covers none of these cases, and an action that needs a review and lacks the provider's decision (a verdict) waits for approval or doesn't run.

The answers below describe Claude Desktop 19.9903.1 or later, in a session that would have switched to the built-in check with a card or notice.

**Is it a Code session, on the device or on an SSH host?** The user sees a notice beginning `Auto mode can't check actions in this session`. Work can proceed, but each action that needs a review waits for the user's approval.

**Are Auto mode block rules set?** Then Code refuses those actions rather than asking, because only a safety check can apply the rules.

**Is it a task, or a scheduled task in either tab?** Claude Desktop refuses actions that need a review and asks no one. In a task, that includes every shell command in Auto mode. Repeated attempts by Claude at such actions stop the task's turn or the scheduled task's run.

**Can a setting restore the built-in check?** No setting does. These approval requests and refusals can also appear on devices where **Server-side Auto mode checks** is off.

**What keeps Auto mode working as before?** A gateway that passes the provider's review through, because sessions that receive verdicts are unaffected.